Build scripts for a parking garage operator's services are being rewritten, and each container image needs whatever lets Claude work with a gate-control tool server started on the same machine. The services use Python, TypeScript, Go and C#. The platform engineer wants the exact install lines.

A local server calls for the Anthropic SDK's client-side MCP helpers, which convert Model Context Protocol (MCP) tools, prompts and resources into Claude API types. Three of the languages need a single command, and the Python one requires Python 3.10 or later:

```bash
# Python
pip install "anthropic[mcp]"

# TypeScript
npm install @anthropic-ai/sdk @modelcontextprotocol/sdk

# Go
go get github.com/anthropics/anthropic-sdk-go/v2/mcp
```

C# takes two commands, because the helpers live in `Anthropic.Mcp` while the MCP client comes from the official `ModelContextProtocol` package:

```bash
dotnet add package Anthropic.Mcp
dotnet add package ModelContextProtocol
```